**Claude can't use the browser on a Windows device**

On Windows, Claude may be unable to use a browser that has Claude in Chrome installed because the browser ignores the per-user native messaging host that Claude Desktop on third-party (3P) registers to reach the extension. This happens when a certain browser policy is disabled, which is how Microsoft's security baseline for Edge sets it. The policy to enable is `NativeMessagingUserLevelHosts`. Doing so has a side effect: per-user hosts registered by other programs become usable by the browser too.